"Add the forward proxy's CA to the images" is a five-step procedure for building Claude Enterprise MCP tunnel stack images for a forward proxy, and it includes pinning the image digests. If you built such images, repeat only those five steps before each upgrade, and build on the new release. The rebuild is needed because an upgrade keeps whatever digests you pinned earlier.